**Fast mode and WebFetch checks behind an LLM gateway**

The fast mode availability check and the WebFetch domain safety check in Claude Code call `api.anthropic.com` directly, even when inference is routed through an LLM gateway. Neither check travels through the gateway. On a network that blocks direct egress, meaning outbound connections, to `api.anthropic.com`, fast mode can report a connectivity error while inference requests through the gateway continue to work.